Running a volunteer-led data tools collective, Amara has watched its charter get edited quietly by whoever had write access. Looking for a model to borrow, she reads how the Model Context Protocol (MCP) project handled the same risk.

Before SEP-2085, created 2025-12-05, MCP had no defined process for amending its governance document. The SEP noted that as the project and community grew, the structure might need to adapt, and that without a process, changes could happen ad hoc, without proper community input or with unclear authority for making them.

SEP-2085 specified an Amendment section for the MCP Governance document to fix this. The timing was deliberate: the procedures were set while project leadership was stable, to ensure continuity and give clear guidance for future scenarios. The SEP is Final and records the design as accepted, so later changes are not shown in it.